**Briefing for Teams Running Several Ad Accounts: Windsor.ai for Search Ads**

**What it is.** Windsor.ai for Search Ads is a Claude marketplace plugin from Windsor.ai, categorized under Marketing and APIs. Through it, users report on and manage search ads in Google Ads, Microsoft Ads (Bing Ads) and Yahoo! JAPAN Ads without leaving Claude.

**Developer status.** The plugin is marked "Verified." In the marketplace, that tier means Anthropic has verified the identity of the developer.

**Contents.** A single agent, `search-ads-analyst`, ships alongside four slash commands: `/campaign-report`, `/pacing`, `/search-terms` and `/wasted-spend`. There are also five skills. Two are tied to a platform (`google-ads` and `microsoft-ads`), and the other three are `search-ads-get-started`, `search-ads-insights` and `search-ads-manage`.

**Onboarding.** `search-ads-get-started` guides sign-in to the Windsor.ai search ads MCP (Model Context Protocol) server. It also connects, or reconnects, accounts on any of the three platforms.

**Budget tracking.** For a team that handles several clients or brands, `/pacing` sets month-to-date ad spend against budget for every connected account, client or brand. Its output includes those projected to end up over or under budget.

**Performance analysis.** `search-ads-insights` can report, rank, compare and trend results in Google Ads, Microsoft Ads and Yahoo! JAPAN Ads. Available measures include spend, clicks, impressions and conversions, along with CTR (click-through rate), CPC (cost per click), CPA (cost per acquisition) and ROAS (return on ad spend).